**Custom roles that keep members on Cowork (local mode)**

The **Custom** role setting lets an organization under the HIPAA configuration keep selected members on Cowork (local mode), meaning Cowork running locally in Claude Desktop, when unified Claude is turned on. Set each such member's role to **Custom**. Then check every custom role the member has: each must include Cowork and leave out **Chat and Cowork unified**. A role on **All capabilities** or **All generally available** includes **Chat and Cowork unified**, so it doesn't meet this requirement.